`secret-config.md` gives the skills of Claude for Manufacturing a check to run before sending a reply. The skill reads the reply once more for two things: any run of eight or more characters from a credential the user pasted, and any rate number the user typed that appears outside the approval draft of `onboarding` step 10. If either is present, the sentence is rewritten around "the token you pasted" or "the rate you gave".